Claude Code usage metrics cover latency, reliability, and usage patterns. They are sent over TLS to Anthropic and to third-party logging infrastructure, and they never include your code, prompts, or file paths. To opt out, set an environment variable:

```bash
export DISABLE_TELEMETRY=1
```

The same variable also disables feature-flag evaluation, which can make Remote Control, the feature that syncs a locally running session across devices, unavailable.